An empty object in a field of a Claude structured outputs response calls for a change to the JSON schema. List the object's keys in the schema when they are known. When the keys can't be known in advance, which is the case of objects with arbitrary keys, use an array for that field.